**Five steps from ledger data to a finished entry**

Five steps take a journal entry from raw data to delivery in Anthropic's finance plugin. Data is gathered first, the entry is calculated second, and the formatted journal entry is generated third. A review checklist comes fourth, and providing the output comes last. This sequence is the workflow of the plugin's `journal-entry` skill, found in the GitHub repository anthropics/knowledge-work-plugins.